# Worked Example: Reading One Cloud Environment from `anthropic_beta_environments`

Suppose a team uses the `anthropic_beta_environments` data source from the Anthropic Terraform provider and wants to know what one listed environment installs and which domains its container reaches. All the attributes involved are read-only.

**Find the environment.** The team scans `items` for the human-readable `name` it recognizes and notes the matching `id`, an identifier in the form `env_...`. The user-provided `description` may help, though it is null when unset. The `metadata` map, a Map of String of user-provided key-value pairs, is another place to look.

**Check the type.** The `config` attribute is either Anthropic Cloud or self-hosted, represented by `cloud` and `self_hosted`. The `self_hosted` schema lists no attributes. This environment is a cloud one, so two nested attributes are available: `packages` for package manager configuration and `networking` for network configuration policy.

**Read the packages.** Under `items.config.cloud.packages`, six attributes each hold a List of String naming packages to install:

- `pip` holds Python packages.
- `npm` holds Node.js packages.
- `go` holds Go packages.
- `gem` holds Ruby packages.
- `cargo` holds Rust packages.
- `apt` holds Ubuntu/Debian packages.

To see the Python dependencies, the team reads `pip`. The block also has a `type` string, the package configuration type, whose one available value is "packages".

**Read the domains.** If the environment uses the `limited` network policy, the team opens `items.config.cloud.networking.limited` and reads `allowed_hosts`, the List of String that specifies domains the container can reach.